Check your permissions before deploying self-hosted Claude Managed Agents on Kubernetes. The install adds a ClusterRoleBinding, Roles, and namespaces to the cluster. Two of the namespace commands, shown here for the sandboxes' namespace `cma`, are repeated for the server's namespace `cma-server`:

```bash
kubectl create namespace cma
kubectl label namespace cma pod-security.kubernetes.io/enforce=restricted pod-security.kubernetes.io/enforce-version=latest
```

Because of everything that gets created, the prerequisite is cluster-admin, or rights equivalent to it.